**Why bother with backups when Claude Cowork can't delete a file without my OK?**

Because your OK can be the mistake. Claude in Cowork won't delete without asking, but if you click through the wrong confirmation, you still lose the file.

Before you start work, look for files that matter and can't be regenerated: old client deliverables, contracts you can't get re-issued, anything you'd be sorry to lose. Make sure a copy of each lives somewhere Cowork can't reach. A cloud backup works, as does a separate folder or a drive that isn't connected. A second copy inside the folder you've pointed Claude at doesn't qualify, since that folder is exactly what Claude can read, write and, with confirmation, delete.